A running coach app analyzes a year of workouts in the background and keeps each athlete's chat on a Claude API message thread. The athlete cancels just after a partial report went out and before Claude responded. The developer wants to overwrite that report with a closing one.

The analysis is an async tool call, which reports `running` and ends with a later result. When no Claude response follows a call's last result, the usual move is to replace that result in `messages`, here with a `failed` result that keeps the partial output. A message thread doesn't permit that: a later request can't change an earlier message.

The app makes the replacement in its own copy of the conversation and then replays the edited conversation in a new thread.